**Reading `async_tools` on a session response**

`async_tools` on a Claude Managed Agents (beta) session response shows the session's async tools setting, which lets the agent keep working during tool calls. Code handling a session that it didn't create checks this value to select how it answers calls. In Python:

```python
def uses_async_tools(session):
    return session.async_tools.type == "enabled"
```

Java and PHP call the field `asyncTools`, and C# and Go call it `AsyncTools`. The code should tolerate an unrecognized `type` (`Type` in C# and Go) or an unrecognized field inside it.